"I updated the stored credential an hour ago, so why hasn't the running process picked it up?" The question comes from a developer at a coffee roaster whose wholesale-ordering assistant reaches its servers through Claude Enterprise.

The tunnel client in a Claude Enterprise MCP tunnel stack reads its connect token at startup. For that reason, the replacement procedures always bring up something new. On Helm, you apply a change that rolls out new pods, then wait until no old pod is left and each new pod is Ready, meaning connected to Anthropic. On Docker Compose, you start a second tunnel client, which reads the new token, and remove the old client after the new one has authenticated.

Expiry matters too: the tunnel client disconnects soon after its token expires. Write down when each new token expires as soon as you receive it.